Ahead of a meeting with her business partner, Noor, co-owner of a craft-beer subscription on Subbly, wants to know how many people are subscribed right now, how many joined recently, how many left and what reasons they gave. She is nervous about asking an AI tool anything that might alter live orders.

The Subbly Ecommerce Toolkit plugin in the Claude marketplace has a component suited to this, `subbly-store-insights`. Its description says it answers business questions about a Subbly store from live data, "without changing anything." The examples it gives are how many active subscribers there are, new signups, cancellations and why customers cancel, revenue, and paid invoices. Noor's four questions are all on that list, and the component reports on her store's data rather than editing it.